Creating a long or intricate animation in Claude draws down more of the plan's usage limit than sending a typical message. Animation work is counted against those limits just as other Claude activity is. Users on Team and Enterprise plans who see their usage climb after building animations are seeing the effect of Claude Motion, the beta feature that produces them.